Your claude.ai sign-in and the way Claude Code starts or syncs aren't things a checked-out repository should control. Claude Code therefore drops the related variables from a project or local `env` block and logs a warning that `claude --debug` reveals. Sign-in examples are `CLAUDE_CODE_OAUTH_SCOPES`, `CLAUDE_CODE_OAUTH_REFRESH_TOKEN`, and `CLAUDE_CODE_OAUTH_TOKEN`. For startup and sync, the blocked names include `CLAUDE_CODE_PLUGIN_SEED_DIR`, `CLAUDE_CODE_PLUGIN_CACHE_DIR`, `CLAUDE_CODE_SYNC_PLUGINS`, `CLAUDE_CODE_SYNC_SKILLS`, and `CLAUDE_CODE_PROCESS_WRAPPER`.